**Claude Code Setup: Purpose and Scope**

Claude Code Setup is a plugin in the Claude marketplace on claude.com. It analyzes a codebase and recommends Claude Code automations tailored to that codebase. According to the plugin's listing, it looks at three aspects of a project, namely its structure, its dependencies and its patterns, and uses them to suggest the most valuable integrations.

In this plugin's vocabulary, an "automation" is an item from one of five categories:

1. MCP servers
2. Skills
3. Hooks
4. Subagents
5. Slash commands

The one-line summary on the marketplace page names four of these as examples (hooks, skills, MCP servers and subagents), while the longer description gives the full set of five by adding slash commands.

Tailoring depends on knowing what kind of project is under analysis. Claude Code Setup works this out by examining package.json, the language files and the directory structure. With the project type identified, it produces suggestions aimed at the specific tech stack, meaning the particular technologies that the project is built with.

The plugin runs in read-only mode. Its output is a set of recommendations, and the user's files are not modified in the course of producing them. The plugin therefore advises on which automations fit a project and leaves the files as it found them.

The marketplace listing for Claude Code Setup showed 195,067 installs.